**Valuation's finished. How do I check it's not nonsense?**

Run five cross-checks, which the valuation-methodologies reference of the initiating-coverage skill calls sanity checks. The skill is part of the equity-research plugin in Anthropic's anthropics/financial-services repository.

1. **Historical multiples**: is the current valuation in line with history?
2. **Peer comparison**: is the premium or discount to peers justified?
3. **Implied growth**: what growth is the market pricing in?
4. **Implied returns**: what is the IRR (internal rate of return) from the current price to the target price?
5. **Market cap analysis**: does the total market cap make sense?

These checks are part of valuation reconciliation, the stage that brings discounted cash flow, trading comps and precedent transactions into one framework.